`assetClass` and `assetBalance` are the two TRES Finance queries that the tres-cost-basis skill, from the TRES Finance plugin for Claude Code, uses to look up asset class IDs. Claude runs one of them first when a cost basis recalculation is meant to target specific assets. The skill's example selects each asset class's `id`, `symbol` and `name`:

```graphql
query AssetClasses($limit: Int) {
  assetClass(limit: $limit) {
    results { id symbol name }
  }
}
```